An esports tournament organizer runs a bracket assistant on Claude Opus 5.6. Multi-turn requests have started to fail, yet the payloads logged by the application never alter old content. The calls travel through a proxy that a hosting partner operates.

The proxy is the place to look. Claude Opus 5.6 has preserved thinking, which means the Claude API runs a prefix check on requests that return thinking blocks. The check fails if `system`, `tools`, or an earlier message changed after a block was produced, or if a thinking block between others was dropped or moved. Append-only code is safe from this only when nothing rewrites its requests on the way. When requests pass through a library, proxy, or gateway, the developer should compare what that layer sends with what the application sent. Here that means putting the app's logged request beside the proxy's outgoing one and looking for differences.